An online bike shop plans three features on Claude Sonnet 5.5: a storefront chat, an internal coding agent, and a monthly written sales analysis. The lead developer needs a sensible first setting for how much work the model puts into each.

Effort, set in `output_config.effort`, trades thoroughness against token use. On Claude Sonnet 5.5, start with `high` unless the workload is agentic or latency-sensitive:

* **Sales analysis:** it is neither agentic nor latency-sensitive, so it starts at `high`.
* **Coding agent:** agentic coding and multistep tool use start at `medium` for well-specified tasks, such as a clearly described bug fix, and move to `high` for harder or longer ones.
* **Storefront chat:** chat and other latency-sensitive work start at `medium` or `low`.

The top two levels, `xhigh` and `max`, belong only where the shop's evals show a quality gain.